One message is enough to get a color rating, a brief justification and two next steps for a customer, saved into the account's folder by Claude Cowork. For an account called Northwind, the wording is: "From the usage data, open Zendesk tickets, NPS responses, and success plan for Northwind, write the account health summary to the account folder: call it red, yellow, or green with the reason in one or two sentences, then the two actions to take this week." This is the sample prompt for Cowork's account tracking use case.